Fuzzy matching, which pairs records that nearly agree, is the method to request in a Claude Cowork reconciliation prompt. References never line up perfectly across entities, so a fuzzy match catches the near-misses that a VLOOKUP drops. The prompt should specify the method outright, as in "fuzzy-match by amount and reference" for an intercompany reconciliation of two subledgers.